`anthropic_beta_tunnel` is a resource in the Anthropic Terraform provider, the public beta provider that manages an Anthropic organization and its Claude Managed Agents resources as code. The resource manages one MCP tunnel. A tunnel lets Anthropic reach MCP servers that sit inside a private network. The feature is not open to every account: tunnels work only for organizations that Anthropic has enabled.